Every time the infrastructure code for a mobile studio's crash-triage agent changes, the launcher service needs a matching edit, because it builds its request field by field from separate Terraform values. The lead engineer would like Terraform to hand over one finished payload.

A configuration that uses the Anthropic Terraform provider (`anthropics/anthropic`) can render the whole Managed Agents session request body as a single output. The `managed-agents/coding-agent` example in the `anthropics/terraform-provider-anthropic` repository does this with an output named `session_request`. With that output in place, one command prints the body:

```bash
terraform output -raw session_request
```

The launcher passes the printed body to the SDK's method for creating a session. That call is still needed, since sessions aren't Terraform resources. The body has to include the agent's `id` and the `environment_id`, which every session requires.